**Q: We're reviewing a vendor deal with a broad exclusion of liability, and I'm new to cross-border work. What legal limits on exclusions does the claude-for-legal skill tell Claude to watch for?**

Anthropic's claude-for-legal vendor-agreement-review skill covers this in its jurisdiction delta check, the step that compares a contract's governing law with known differences in enforceability. On liability exclusions it makes two points. First, it says EU and UK unfair contract terms rules constrain consumer exclusions, and it cites UCTA 1977 and the Consumer Rights Act 2015. Second, it says some US states limit the exclusion of gross negligence or willful misconduct. The skill marks the item `[jurisdiction — verify]`, so both points should be verified for the law governing your contract.